Protected health information (PHI) does not belong in a Claude API request that has tool use or thinking cleared in real time, because the feature doing that clearing is not HIPAA eligible. Zero data retention gives a different answer: both Legacy ZDR and Enterprise Frontier Safeguards ZDR (EFS ZDR, in beta) cover it. The feature is called context editing, and it is used by sending `context_management` to the `/v1/messages` endpoint.